**Trimming turns from an invoice agent**

*Q:* Trace of my Claude API invoice agent: one turn converts CSV to JSON, one finds the vendor by ID, one adds up line items. Each turn is a model call. How do I speed those up?

*A:* Remove them from the model altogether. A format conversion, a lookup by key and arithmetic that your application can do are all steps that need no model call, so write them as ordinary code. The gain comes from the call count: each call pays its own time to first token, and in a multi-turn agent the number of calls is often the dominant part of the wait. Since this changes what the model sees, confirm quality on your eval.